Filtering of Claude API requests can break model calls after self-hosted Claude Managed Agents moves up from 0.16.0 or an earlier release. If a proxy between your server and the API does that filtering, update its rules to permit one header and one field. Operators who can't alter the proxy should turn off earlier thinking instead. The header is `anthropic-beta`, and the field is `thinking.block_binding`.